**Q: Mobile users get walls of text from our assistant. When someone switches devices mid-session I want shorter answers, but I can't afford to lose the cached history. How do I build that request?**

Leave the top-level `system` block byte-identical from request to request, and append the new rule as a system-role message after the latest user turn. In the Claude API request JSON:

```json
"system": [{"type": "text", "text": "<stable core>", "cache_control": {"type": "ephemeral"}}],
"messages": [
  ...history,
  {"role": "user", "content": "..."},
  {"role": "system", "content": "Terse mode enabled - keep responses under 40 words."}
]
```

Prompt caching is a prefix match, and nothing ahead of the new message changed, so the cached prefix survives. This needs a supporting model and platform, such as Claude Haiku 5.5, and no beta header. Claude Sonnet 5 doesn't support it.